To print Claude's reply piece by piece in Python while the SDK also assembles the message, open a streaming context and loop over its text. In the Anthropic Python SDK, the object bound by `as stream` is a `MessageStream`: it is iterable, it emits events and it accumulates messages. It comes from a context manager called `MessageStreamManager`, the return value of `client.messages.stream()`.

```python
from anthropic import Anthropic

client = Anthropic()

with client.messages.stream(
    max_tokens=1024,
    messages=[{"role": "user", "content": "Name three rivers."}],
    model="claude-sonnet-5-6",
) as stream:
    for text in stream.text_stream:
        print(text, end="", flush=True)
```

This example uses the synchronous client. The async form changes only to `async with` and `async for`, on an `AsyncAnthropic` client.